Having new matches delivered to Slack, Google Chat or a webhook is the job of a feature called a watch. A user can set up watches through the Crustdata plugin, listed in the Claude marketplace as Crustdata: B2B Contacts, Prospecting & Recruiting. Its listing places watches under "More", next to searching social posts, searching the web and reading web pages.